Someone at a conference told a general counsel that his company ought to be worrying about a certain AI law. He brings it up while configuring his legal team's assistant and expects it to be added to the list of rules the company must follow.

In Anthropic's claude-for-legal repository, the ai-governance-legal plugin's cold-start-interview skill, which interviews a team and records its practice profile, instructs Claude not to assume that any specific regime applies. The skill observes that companies often get told they "should probably care" about a given AI regime. Before treating one as in scope, Claude is to research whether the regime actually reaches the company, checking three things: jurisdictional nexus, threshold and system category. For the general counsel, the law he heard about counts as in scope only after that research shows it reaches his company.